**Q: I've got a finished design in Sketch but I'd like to see other takes on it. Can Claude help me build on what's already there?**

The Sketch listing on the Claude marketplace includes this among the uses of Sketch's MCP server, the local server inside the Sketch Mac app that Claude connects to. Its wording is "Expand and iterate on existing designs — try out new directions, generate alternative flows, and more". The starting point is work that already exists in Sketch. From there, the two examples that the listing gives are experimenting with a different direction for a design and producing alternative flows. The server works with any open document, so the design that you want to develop further should be open in Sketch, with the server started from the command bar.